Out of the box, Claude Code tracks the Git files changed during a Bash command in two permission modes, auto mode and `bypassPermissions` mode, when it directs Claude to make file edits through Bash. To get the same tracking in all permission modes, set the otherwise unset key `bashEditDiffEnabled` to `true` in user settings, managed settings, or JSON passed with `--settings`. This needs v2.1.269 or later. A single session can override the key through the environment variable `CLAUDE_CODE_BASH_EDIT_DIFF`.

```json
{
  "bashEditDiffEnabled": true
}
```